**Following the data: what early runs feed in a Claude cost search**

In an eval-driven effort to lower a Claude app's cost, very little new data is bought before the model × effort grid opens. Three sets of inputs do the early work, and some serve more than one purpose.

*Baseline repeats.* These runs of the existing setup are made to establish the noise bar. Their transcripts also yield two of the three signals in the round-0 diagnostic: the share of tokens that are output, and the number of turns per task. Reading them requires no further runs.

*One or two cheap cells on the old model.* The third signal, effort sensitivity, cannot be read from repeats at a single effort. You buy it by running the old model at a different effort level, before the grid spends anything. These cells normally deliver a second product too: a billing texture (the token usage profile of the workload) at low effort.

*Token prices for each candidate tier.* The cost-plausibility screen multiplies a tier's prices by that low-effort texture to project the tier's low cell. The projection helps decide whether the tier belongs in the grid, and the verdict is recorded in the pre-registration along with its basis.

Sometimes no low-effort texture exists and the only profile is the baseline's at its own effort. In that case, discount it first by the effort ratio measured in round 0. As an illustration with made-up figures, if the ratio is 1.5 and the unmatched projection is $0.60 per task, the discounted figure is $0.40. Using $0.60 would overstate the low cell by about the ratio, and at screen time that error leans toward dropping a tier without anyone noticing.